**Dividing the work between `thinking` and `effort`**

Two Claude API parameters, `thinking` and `effort`, answer separate questions. `thinking` settles whether thinking blocks, the reasoning Claude writes ahead of its answer, are produced. `effort` has a wider reach: it sets how much work goes into the entire response, covering text, tool calls and any reasoning. The two overlap in adaptive thinking mode, where Claude determines when and how much to think. In that mode, the default on Claude Sonnet 5.5, the effort level also influences how frequently Claude thinks and how deep that thinking goes.